**Q: I run Claude Code on a remote box over SSH, usually inside tmux. Selecting text with the mouse doesn't work properly and scrolling is broken too. Is my terminal misconfigured?**

What you're seeing is a known gotcha: Claude Code's terminal UI captures mouse events, and over SSH or in tmux that can break both copy/paste and scrolling. You can hold Shift while you select text, which bypasses the capture, or you can configure tmux to pass mouse events through.

If the goal is simply to get text out, skip mouse selection altogether. The `/copy` command puts Claude's last response on your clipboard, and `/export` writes the whole conversation to a file. Both sidestep the problem entirely.